**Two sessions or a shorter guest list: where that offer comes from**

In an example calendar agent built on the Claude API, `claude-opus-5-6` is expected to tell the user that events hold only 10 attendees, then propose splitting the meeting in two or letting the user choose 10 people. The user had asked for a one-hour all-hands at 10am on Monday, March 30, 2026, with 15 email addresses. The model learned of the limit from the failed `create_calendar_event` call, whose result was flagged `is_error` and carried the message "Too many attendees (max 10)".